Claude's Google Drive connector searches for and retrieves Google Docs, and it reads Sheets, Slides, PDFs, images, and MS Office files. It can look up a file's metadata and preview the file directly without searching first. It also views file permissions and lists recent changes to the Drive. One restriction applies to reading: Claude extracts only text content from a Google Drive file, and images embedded in documents are not processed.